A finance partner to an engineering group is reviewing a proposal to switch the model behind the team's automated coding agents. He wants to know how anyone could compare quality and price before committing.

Doctolib settled that question by experiment. Anthropic's case study reports that the healthcare company ran A/B tests, side-by-side comparisons, across a set of real tasks to choose the model for its remote coding agents. In those tests Claude Opus 5.5 produced clearly better results than Sonnet 5.0, the agents' previous default, at 2.5 times lower cost per pull request. The unit of cost was the pull request, a proposed code change, and the result comes from Doctolib's own tasks. Doctolib then made Opus 5.5 the default for its remote agents and favored it for high-impact tasks.